# Decision guide: simplify or retry after a Claude schema compilation error

The Claude API compiles the schemas used for structured outputs, and that step can fail. Some failures call for a simpler schema and others for a later attempt.

| What you see | Meaning | Action |
|---|---|---|
| 400, `Schema is too complex for compilation.` | The combined complexity of your schemas exceeds internal limits | Reduce complexity |
| Compilation timeout of 180 seconds | The compiled result is very large | Reduce complexity |
| 429 `rate_limit_error`, code `schema_compilation_rate_limit_exceeded` | Your organization spent its share of compile time | Retry later, or send fewer different schemas |
| 529 `overloaded_error` | The API is busy compiling schemas | Retry later |

**Simplify** in the first two cases. The timeout is the final limit, and schemas that cleared the explicit check can still run into it.

**Retry** in the last two, which a request with a JSON output schema can receive before Claude runs. Sending many distinct schemas is one way to exhaust the compile share. Once it is gone, even a schema that compiled earlier can be refused with the 429.

**Account for the platform.** On Amazon Bedrock and on Claude Models on Google Cloud (Google managed), an exhausted compile share is reported as a 529 error in place of the 429. A 529 on those two platforms can thus point to your organization's own compile usage.

**Leave batches alone.** When a request inside a batch meets the rate limit or overload error, the API keeps retrying it until the batch expires.